Workload authorization grants need attention before a database restore in self-hosted Claude Managed Agents. A restore replaces the deployment's database with a backup, and it can remove the credentials of those grants. Operators of deployments that use workload authorization grants should read the rollback rules for grants first, before they begin any of the restore steps.